**Q: So I've been digging through every controller on `IMeetingService` looking for a way to invite a bunch of contacts at once in the Zoom Windows Meeting SDK. It has to be in there somewhere, right?**

A: It isn't under the meeting service. Batch inviting contacts goes through the auth service. The Zoom plugin's singleton hierarchy guide, in Anthropic's knowledge-work-plugins repository, gives the path as `IAuthService` → `INotificationServiceHelper` → `IPresenceHelper` → `IBatchRequestContactHelper`. That runs from Level 1 of the SDK's singleton tree down to Level 4. `IAuthService` has just two Level 2 children: `INotificationServiceHelper`, which starts this chain, and `IDirectShareServiceHelper`, a leaf with no children of its own.